# Troubleshooting: misplaced edits with the Claude text editor tool

The text editor tool on the Claude API (`str_replace_based_edit_tool`) sends commands that your application runs against real files. When reads or edits land in the wrong place, check your handler against these rules.

**A partial read is off by one line.** The `view` command accepts an optional `view_range`, an array of two integers for the first and last line to show. Counting begins at 1, not 0.

**A range ending in -1 comes back short or empty.** An end value of -1 means continue to the end of the file. `[16, -1]` asks for line 16 onward.

**A range has no effect on a directory.** That is expected, because `view_range` is for files only.

**Inserted text sits one line too high.** In the `insert` command, `insert_line` names the line after which the new text goes. A value of 5 places the text between lines 5 and 6, and a value of 0 places it at the very top of the file.

**Line-based requests point at the wrong lines.** Look at what you return for `view`. You aren't required to number the lines, yet successful use of `view_range` and `insert_line` depends on those numbers. Return lines in a form such as `1: def is_prime(n):`.

**A replacement finds nothing to replace.** The `str_replace` command swaps `old_str` for `new_str`, and `old_str` has to be an exact copy of what is in the file. Whitespace and indentation count, so compare the string with the file character by character.